The Step 2 subskill of Anthropic's clinical-trial-protocol Claude Code skill (GitHub repository anthropics/healthcare) labels one instruction about the Table of Contents as CRITICAL. Claude is to extract the exact Table of Contents structure from the protocol template and include it verbatim in the generated protocol, placed after the title page. The subskill also spells out a table of contents under the heading "Use the below table of contents exactly!", and its first entry is STATEMENT OF COMPLIANCE.